**Q: If I never set effort, do all Claude models run at the same level?**

No. Effort, the setting that trades cost against intelligence on a single model, has a default that depends on the model:

| Model | Default effort |
| --- | --- |
| Claude Haiku 5.5 | `medium` |
| Claude Sonnet 5.5 | `high` |
| Claude Opus 5.5 | `medium` |
| Claude Fable 5.1 | `high` |
| Claude Fable 5.2 (Messages API) | `high` |

This matters when you read or run comparisons. A test of Claude Opus 5.5 against Claude Sonnet 5.5 "at defaults" compares `medium` with `high`, so record the effort level next to each model's score and cost.